Both list endpoints of the beta Safety Cases API, in Anthropic's Compliance API, wrap their results the same way: a `data` array plus `next_page`. What differs is the object inside. A message from Anthropic (a Safety Notice, example ID `rvn_01Jt5Yw2MnQx8VbK4zRcHd6F`) has the `type` `compliance_review_notice`. A Safety Case (example ID `rvc_01Hq3Zt8KpWv5NcR2yLbXs7D`) has the `type` `compliance_review_case`, and a tool that needs just one case can fetch it with `GET /v1/compliance/review/cases/{case_id}`.